Claude finds the files of an Agent Skill by navigating the Skill's directory as a filesystem, so the way paths are typed matters. A command such as the following shows the expected style:

```bash
python scripts/pdf_to_images.py form.pdf
```

The script here is one the author would write. The same style applies to references like `reference/sales.md`. Every directory separator in the Skill should be a forward slash, and the backslash form, known as a Windows-style path, should be absent.